Searching the application code of a concert-ticket chatbot for an expiry setting turns up nothing. The developer wants to cap how long the credential used for Claude API calls stays valid after the bot authenticates through Idira Secure Workload Access (SWA).

That control lives on the Workload Identity Federation rule. The bot exchanges its JWT-SVID, SWA's short-lived identity token, for an Anthropic access token, and the rule's `token_lifetime_seconds` limits how long that access token lasts. A ten-minute limit looks like this within the rule:

```json
"oauth_scope": "workspace:developer",
"token_lifetime_seconds": 600
```

Other factors can also limit the lifetime. When the Anthropic SDK needs a new access token, it rereads the token file or calls the token provider. The SWA trust domain's `jwt.token_ttl` is a separate setting for the JWT-SVID, and it should be `3600` seconds or less.